**The call succeeded and I sent a schema. Is there anything left to check before I deserialize Claude's reply?**

Yes, look at the stop reason, which tells you why the response ended. With JSON outputs on the Claude API (a schema in `output_config.format`), two events can end a response early: a refusal, or reaching the token limit. Either one can leave you without the complete JSON that your parser expects.

Read the stop reason first, and parse only when the response wasn't cut short. An email extraction job, for example, should route refused or truncated responses to an error path and keep them away from the step that stores the fields. When streaming, the stop reason arrives in the `message_delta` event, and you should check it before using the output.